# Design note: how far a Claude Code MCP parameter rule reaches

**Goal.** Keep Claude Code from opening pull requests in repositories whose names begin with `acme-private`, through an MCP server configured under the name `github`.

**Mechanism.** A deny rule shaped `mcp__<server>__<tool>(param:value)` goes into a settings file. Everyone who depends on the rule needs Claude Code v2.1.352 or later, the version from which settings files support parameter rules for MCP tools.

```json
{
  "permissions": {
    "deny": ["mcp__github__create_pull_request(repo:acme-private*)"]
  }
}
```

The rule blocks the `create_pull_request` tool when `repo` starts with `acme-private`.

**Matching beyond the literal text.** Deny and ask rules on an MCP parameter also apply in the following situations.

| What Claude sends | Outcome |
| :- | :- |
| The parameter name or value in different letter case | Case is ignored for both, so the rule still applies |
| A list of strings, numbers or Booleans | The rule applies if any element matches |
| An object | The rule applies, and the value in the rule isn't checked |
| A list containing an object | The rule applies, and the value in the rule isn't checked |

**Consequences.** One rule covers capitalization variants, so a `repo` value of `ACME-Private-api` needs no separate entry. A list that mixes a matching repository name with unrelated ones is blocked as well. The object cases are the broadest: if Claude sets `repo` to an object, the call is blocked whether or not anything in it resembles `acme-private*`.